**Handling the `SDKError` from `StartRecording()`**

`StartRecording(startTime)` on the Zoom Meeting SDK recording controller returns an `SDKError`. The error-handling example in the Windows local-recording guide of the partner-built Zoom plugin (Anthropic's knowledge-work-plugins repository) switches on that value, with five named cases and a default that prints the error.

```cpp
SDKError err = g_recordController->StartRecording(startTime);
switch (err) {
    case SDKERR_SUCCESS:
        std::cout << "Recording started" << std::endl;
        break;
    case SDKERR_NO_PERMISSION:
        std::cerr << "No permission to record" << std::endl;
        g_recordController->RequestLocalRecordingPrivilege();
        break;
    case SDKERR_WRONG_USAGE:
        std::cerr << "Cannot record now (meeting not started?)" << std::endl;
        break;
    case SDKERR_SERVICE_FAILED:
        std::cerr << "Recording service failed" << std::endl;
        break;
    case SDKERR_NO_RECORDING_IN_PROGRESS:
        std::cerr << "No recording in progress" << std::endl;
        break;
    default:
        std::cerr << "Error: " << err << std::endl;
}
```